LG CNS is the IT services and digital transformation arm of LG Group. Anthropic's customer case study of the company lists approximately 7,000 employees and $4.2 billion in 2025 revenue. For more than 35 years, LG CNS has built and operated mission-critical systems for three kinds of clients: financial institutions, manufacturers and public-sector organizations. The company uses Claude Code to modernize legacy enterprise systems.